**Three visual signals in a hillclimb report and the question each one answers**

Colour and badges in a hillclimb eval's `report.html` are driven by separate fields of the `hillclimb/v2` `state.json`. Reading them as one signal leads to wrong conclusions, so it helps to take them one question at a time.

**Which direction is good?** Each `Metric` may set `better` to `"higher"` or `"lower"`, and delta colouring follows that choice. The default is `"higher"`. A metric that counts mistakes needs `"lower"` so that a drop is coloured as an improvement.

**Is the change larger than noise?** The answer sits on the `Variant`, the record of one version under test:

```ts
paired?: { [split]: { [metric_id]: PairedDelta } }
```

A `PairedDelta` summarises per-case differences against the baseline in the fields `mean`, `ci_lo`, `ci_hi`, `n` and `significant`, where `significant` means that the confidence interval excludes zero. The renderer checks `.significant` before heat-tinting a cell, and a within-noise delta is left neutral. Take a validation split on which `v3` shows a small positive `mean` but an interval that spans zero. The cell gets no tint, and the figures stay in `paired` for audit.

**Should this variant be read with caution?** Two optional `Variant` fields raise WARNING badges. Setting `suspicious: { note: string }` adds a WARNING badge with a tooltip. Supplying `errors` adds a badge reading "WARNING N not scored", which refers to attempts that the means never include.

The signals can appear together. A variant may show a tinted, favourable cell and a not-scored badge at once, in which case the favourable mean describes only the attempts that were scored.